During code review at a company that sells a real-estate listing writer, someone spots a `for attempt in 0..3` loop with a sleep inside, wrapped around every Claude call. The author explains that it guards against requests that fail now and then.

The Claude API Rust SDK, currently in beta, already covers this: it retries failed requests itself. The hand-written loop repeats work that the client does, so the call can stand alone, and the code only has to decide what to do with an error that still comes back:

```rust
match client.messages().create(params).await {
    Ok(message) => println!("{}", message.text()),
    Err(error) => return Err(error.into()),
}
```

When the listing writer needs different handling for different failures, it can add arms that match on the `CallError` variant and, for API errors, on `kind()`. Matching on the message text is never the way to do it.